**How much permission does it take to make a plugin run in Slack?**

A plugin's hooks and MCP servers execute in Claude's sessions once that plugin is on the list of a Claude Tag Bundle those sessions use. A Bundle is what equips Claude with tools in the Slack workspaces and channels it's attached to. Through the Claude Tag API, in beta and offered to Claude Enterprise organizations only, putting a plugin on that list takes a single scope on an Enterprise Admin API key, `write:claude_tag`. Because nothing more is required, restrict who has such a key.